Inventions, patent applications, strategies, and reports are the four types of portfolio material that a user can look up and read within a Claude conversation. This ability comes from Lightbringer, a patent and invention management plugin in the Claude marketplace, and it depends on the plugin being connected. The portfolio in question is the user's own IP (intellectual property) held in Lightbringer.